**My Claude Code screen keeps flashing and the scroll position jumps around while Claude works. Any fix?**

Switch Claude Code to fullscreen rendering mode, which is the fix for a display that flickers or a scroll position that jumps while Claude is working. Run `/tui fullscreen` inside your session to make the change.

Expect one change in habit: in fullscreen mode you no longer scroll with your terminal's native scrollback. Scrolling happens inside Claude Code itself, with the mouse or the PageUp key. The switch isn't available if you use screen reader mode, where Claude Code renders plain scrolling text in every session except attached background sessions.